**Q: Our Foundry deployment of Claude is the Anthropic-hosted kind. Should I pin web fetch to the 2025 version to be safe?**

There's no need to pin it. Microsoft Foundry deployments hosted on Anthropic offer the web fetch tool through the Messages API on all models, and they support all tool versions. The limit to `web_fetch_20250910` applies only to deployments hosted on Azure. You can use the newest version:

```json
{"type": "web_fetch_20260318", "name": "web_fetch"}
```

It supports dynamic filtering, in which Claude runs code to filter fetched content before it reaches the context window, with Claude 4.6 and later models and Claude Mythos Preview. Because of that filtering, `web_fetch_20260209` and later versions are not eligible by default for two zero data retention arrangements, Legacy ZDR and EFS ZDR.